Rahul administers developer tools at a logistics company. He put a standard commit credit line in a repository's `.claude/settings.json`, then learned that one engineer's CLAUDE.md instructions say to leave such lines out. He wants to know which one is meant to win.

The line comes from Claude Code's `attribution` setting, whose `commit` and `pr` strings define the text for commits and pull requests. Claude Code tells Claude that a user's own instructions about attribution, such as a CLAUDE.md or memory rule, take precedence over those lines. With the line in project settings, the engineer's rule is the one given priority.

The exception is a line set in managed settings, the settings an organization deploys. Rahul can deploy it there:

```json
{
  "attribution": {
    "commit": "Generated with AI\n\nCo-Authored-By: AI <ai@example.com>"
  }
}
```